# Code review: a Claude Code `managed-settings.json` with picker rows and contracted rates

The change under review sets `modelPicker` (rows for the `/model` picker) and `modelPricing` (rates for reported spend). Both need Claude Code v2.1.242 or later.

```json
{
  "modelPicker": {
    "options": [
      { "model": "us.anthropic.claude-opus-4-8", "label": "Opus (production)" },
      {
        "model": "us.anthropic.claude-sonnet-4-6",
        "label": "Sonnet (production)",
        "description": "Day-to-day work"
      }
    ]
  },
  "modelPricing": {
    "multiplier": 0.85,
    "overrides": {
      "claude-sonnet-4-6": {
        "input": 2.4,
        "output": 12,
        "cacheRead": 0.24,
        "cacheWrite": 3
      }
    }
  }
}
```

**On `options`.** The shape is valid: `model` is the only required field in a row. `replaceBuiltInOptions` is absent, so the two Bedrock deployments follow the built-in lineup. The Opus row omits `description`, so it will get a generic second line. Had a row omitted `label`, its title would be the built-in name of a known model, or else the model ID.

**On future rows.** If you later list a model newer than the Claude Code version installed, give that row a `behavesAs` string naming a model the version knows, for example `claude-opus-4-8`. Claude Code then borrows that model's capabilities and effort defaults without changing the row's label or the ID in requests. The field needs v2.1.257 or later.

**On `multiplier`.** Please confirm the intent. With both fields set, 0.85 takes 15% off every figure, and that includes the Sonnet 4.6 row. If the Sonnet rates are already final, use `overrides` alone. For a flat discount with no per-model rates, use `multiplier` alone.

**On the markup you asked about.** A `multiplier` above 1, with a ceiling of 10, raises every figure. It requires v2.1.271 or later; older versions print a warning, ignore that `multiplier` and keep the rest of the setting.